`--gap` and `--radius` are the two spacing variables in the CSS of the build-dashboard skill, from Anthropic's Data Analyst plugin. `--gap` is 16px and `--radius` is 8px. The skill also repeats one card style on three classes: `.kpi-card`, `.chart-container` and `.table-section`. Each gets the white `--bg-card` background (#ffffff), rounded corners from `--radius`, the same padding and the same light shadow.

```css
:root {
    --gap: 16px;
    --radius: 8px;
}

.kpi-card {
    background: var(--bg-card);
    border-radius: var(--radius);
    padding: 20px 24px;
    box-shadow: 0 1px 3px rgba(0, 0, 0, 0.08);
}
```